**Every tunnel client we have is needed, and together they hit the maximum for our MCP tunnel. It's Claude Enterprise on Helm. What has to be configured differently?**

Change the rollout strategy of the Helm install. That's the step for a Helm deployment that has to run at the tunnel's capacity limit.

Treat it as the exception. The normal guidance is to stay below the tunnel maximum, because a tunnel client refused at the limit waits, repeating `relay authenticated` in its log. When there's a client that you can spare, stop it instead, which on Helm you can do by lowering `gateway.replicaCount` and applying the change. Only when you have to stay at the limit do you turn to the rollout strategy.